**Clearing sites that are waiting after an update**

After a Claude Science plugin update adds sites, they wait for approval, and who approves depends on the plan. For Team and Enterprise, an Owner opens **Organization settings > Capabilities** or **Organization settings > Claude Science**. A Pro, Max, or Ultra user opens **Settings > Capabilities** or claude.ai/science, on claude.ai or in the Claude desktop app. Either way, find the notice about new resources and choose **Review**. Every new site in the list is then approved by selecting **Allow sites**, which may read **Allow site**.